**Q: My understanding is that an entry in anthropics/claude-code-playground can depend on a library whose license isn't permissive, provided that it's flagged. Is that right?**

A: As far as the pre-flight checklist in the repository's pull request template goes, yes. It requires the Dependencies table to be filled in and "every license permissive or flagged", so a license that isn't permissive has to be flagged. The same checklist item in Anthropic's anthropics/claude-code-playground template carries two more conditions. The entry's name must contain no trademarks. Third-party names and assets must be cleared, and they must also be listed under Third-party notices. All of these sit behind a single checkbox, so ticking it covers the entry name, the Dependencies table and the third-party material together.